`xlsx`, `docx`, `pdf`, and `pptx` are the skill IDs of the pre-built Anthropic Skills, the Agent Skills that Anthropic maintains. In a Claude Messages API request, each one goes into `container.skills` as an entry with `type` set to `anthropic`. The optional `version` takes a date such as `20251013` or the word `latest`. The request also needs the code execution tool. These Python arguments to `client.messages.create` select the Excel Skill:

```python
container={
    "skills": [{"type": "anthropic", "skill_id": "xlsx", "version": "latest"}]
},
tools=[{"type": "code_execution_20250825", "name": "code_execution"}],
```